After a long afternoon working with Claude on a data pipeline, Amara had picked up several things worth keeping: a shell command that did what she needed, a coding convention the project followed, and an oddity in her local setup. She didn't want to rediscover them next week.

The CLAUDE.md Management plugin includes a command for this moment:

```
/revise-claude-md
```

It helps capture learnings at the end of a session. The plugin's listing gives three kinds as examples: bash commands discovered, code patterns followed and environment quirks encountered. These match what Amara collected that afternoon. The command suggests updates that put such learnings into project memory, the CLAUDE.md files that give Claude context for working in a codebase, and nothing is applied until she approves the changes.